**Q: I went through the solo setup for the litigation-legal plugin and it never asked how I like my demand letters. Did it miss a step?**

No, the omission is deliberate. The solo path of the `/cold-start-interview` skill in Anthropic's claude-for-legal repository does not ask about demand-letter practice, because demand posture (tone, time limits, marking and signer) is set per matter rather than per practice. For a solo lawyer, the question of who signs answers itself, since you do, and tone, marking and timing depend on the specific dispute. Those questions come later: `/litigation-legal:demand-intake` asks about them when it drafts.